A practical look at Claude as an operating system, rather than a deep dive on one feature, is how one session at Code w/ Claude 2026 is described. That framing comes with a wide subject, namely Claude Code applied across every function of two businesses, from proposals and newsletters to security scans. The session with this description is "Running every layer of two businesses with Claude Code".